`MobileRTC` is the module a Swift app imports to use the Zoom Meeting SDK for iOS. In the partner-built Zoom plugin for Claude, `MobileRTC.shared().getMeetingService()` yields the meeting service, and `meetingService.getInMeetingAICompanionController()` yields the AI Companion controller. That controller then provides `isAICompanionEnabled()`, `getAvailableFeatures()` (cast to `[MobileRTCAICompanionFeature]`) and `isFeatureAvailable(.smartSummary)`, which checks for the automatic meeting summary.

```swift
import MobileRTC

guard let meetingService = MobileRTC.shared().getMeetingService(),
      let aiController = meetingService.getInMeetingAICompanionController() else {
    return
}

let isEnabled = aiController.isAICompanionEnabled()

if let features = aiController.getAvailableFeatures() as? [MobileRTCAICompanionFeature] {
    for feature in features {
        print("Feature: \(feature.rawValue)")
    }
}

let hasSummary = aiController.isFeatureAvailable(.smartSummary)
```